While setting up a Claude account between shifts, a paramedic named Tunde sees a text arrive containing six digits. He isn't sure whether it is a password he should save or something he needs to use right now.

Those digits are the code for Claude's phone verification. During account creation, Claude sends a six-digit verification code by text message to the phone number the user entered. Tunde's task is to type those six digits on the verification screen. Entering them confirms that he has access to that phone number, which is what this step checks. The code is temporary, so there is no reason for him to store it for later. He should enter the most recent code he received.